A supervising attorney new to a housing clinic finishes reading a drafted case update and notices a set of options at the bottom. She asks whether the tool has already chosen a course of action, and where the options came from.

Nothing has been chosen. The `status` skill of Anthropic's legal-clinic plugin, in the claude-for-legal GitHub repository, tells Claude to end with a next-steps decision tree, a set of branches for what to do next. The tree is defined in the `## Outputs` section of the plugin's CLAUDE.md config file. Claude is told to customize the options to what the skill just produced, whether that was a client letter, an internal memo or a court report.

The skill states the division of roles in one line: "The tree is the output; the lawyer picks." She selects the branch.